**Q: How do I tell that Claude Desktop really picked up the setting for preinstalled SSH programs? My pilot laptop seems fine, so is that proof enough?**

The proof is a log line, and the pilot speaks only for itself. Have the user quit and reopen Claude Desktop and connect to an SSH host. With `sshHostProgramsPreinstalled` on, `ssh.log` in the device's logs directory contains this text:

```text
two programs preinstalled on SSH hosts
```

Look for it on every device. When Claude Desktop can't read a device's policy, it can upload the remote server and Claude Code to home directories on the host, as it does without the key.